Listing workspaces on Claude Platform on AWS or on Claude Models on Google Cloud (Anthropic managed) requires two changes from a Claude Console setup. The request is addressed to the cloud platform's base URL, with Google Cloud using its organization-level one. It also carries that platform's credentials instead of a Console Admin API key (`sk-ant-admin...`) or another standard credential. Both rules apply to every Admin API call on these platforms.